An inventory assistant for a chain of bike shops asks a warehouse server for stock counts. Now and then that server accepts a request and goes silent, and the agent waits far longer than the developer expected before it learns that anything failed.

The assistant uses Claude Managed Agents (beta) with a self-hosted worker, the process that claims and runs sessions on the developer's own host. The warehouse server is a wrapped MCP server, which the worker calls through an MCP client. With no timeout on that client, a hung call turns into an error tool result only when a backstop fires, meaning a fallback limit that ends the wait. That takes 325 seconds in Python and Go (the worker's tool call limit) and about a minute in TypeScript (the MCP SDK's default request timeout). The missing piece is a timeout on the MCP client itself.